Files in a local folder aren't uploaded when the project built from that folder moves into a Claude account. The move happens automatically, and the files remain on the computer, where a cloud session can reach connected folders only while Claude Desktop is open. This is how Claude Cowork treats projects that a user created from a folder on their own machine.